`anthropic.types.beta` supplies the two Python types that annotate a manual loop over the beta browser toolset:

```python
from anthropic.types.beta import BetaMessageParam, BetaToolResultBlockParam

messages: list[BetaMessageParam] = [{"role": "user", "content": "Open example.com"}]
results: list[BetaToolResultBlockParam] = []
```

The first types the conversation and the second types a turn's tool results. The Anthropic TypeScript SDK uses `Anthropic.Beta.BetaMessageParam[]` and `Anthropic.Beta.BetaToolResultBlockParam[]` for the same arrays. It also narrows the filtered calls with the guard `(block): block is Anthropic.Beta.BetaToolUseBlock`.